Simpler cache management was a prompt caching improvement for Claude 3.7 Sonnet that Anthropic announced on March 13, 2025. Prompt caching stores frequently used context for reuse between API calls. After the update, when a developer sets a cache breakpoint, Claude automatically reads from the longest previously cached prefix. Developers no longer need to manually track and specify which cached segments to use. At announcement, the feature was offered on the Anthropic API and Google Cloud's Vertex AI.